**Worked example: filling in a form with Claude's built-in browser**

Suppose an employee named Priya uses Claude Desktop on third-party (3P), the form of the app that routes model inference through a provider her organization has configured. Her admin has already enabled the built-in browser, so the app shows a Browser pane. Priya wants help with an order form on a supplier site that requires her to sign in.

First, the site has to be one that Claude is allowed to open. Admins can choose which sites Claude may open in the built-in browser, and in this example Priya's admin has allowed the supplier site.

Next, Priya signs in to the supplier site in the Browser pane and approves the site. Approval is the step that lets her work with Claude on that site's pages. After it, she and Claude work on the pages as they appear to her, and that includes the pages behind her sign-in, such as the order form she reaches only when signed in.

Finally, she gives directions. In the built-in browser, people can direct Claude to read pages, click, type, and fill in forms on the sites they work in. Priya asks Claude to read the page listing her previous order, click through to a new order, and fill in the form with the same quantities.